**Q: Newbie here. The INC-2101 sample in Anthropic's "Ship Your First Managed Agent" workshop is named "cart-n-plus-one". What actually went wrong in that story, and why would it make things slow?**

The name refers to the N+1 query pattern, where code that should fetch its data in one batch hits the database repeatedly instead. In the fictional INC-2101 record, dated 2026-02-11, the root cause is commit 5d0c7aa, a refactor that moved a batched `cart_items` query inside a per-cart loop. The record states the effect this way: "One query per request became one query per item." Each request therefore ran many queries where it previously ran one, and the damage showed up in the cart's p99 latency, the 99th-percentile response time that reflects the slowest requests.